**Q: I heard Anthropic's mitigations completely eliminated prompt injection in Claude in Chrome when the pilot launched. True?**

A: No. Anthropic reported in August 2025 that adding safety mitigations to Claude in Chrome's autonomous mode reduced the prompt injection attack success rate from 23.6% to 11.2%. Prompt injection means hiding malicious instructions in websites, emails or documents so that an AI acts on them, and some of those attacks still succeeded in testing. Anthropic described the 11.2% result as a meaningful improvement over its existing Computer Use capability, where Claude could see the user's screen but lacked the browser interface. The mitigations brought browser attack success rates below computer use levels.